Aisha coordinates an office relocation and has enough people on paper, yet she worries about money drifting off plan and about one late delivery pushing back the move date.

Her two concerns map onto the Budget and Time dimensions of the capacity-plan skill in Anthropic's Operations plugin, which plans along People, Budget and Time. On the money side, Budget covers operating budget by category, project-specific budgets, variance tracking, and forecast vs. actual. Time handles the schedule: project timelines and dependencies, critical path analysis (finding the chain of tasks that sets the finish date), buffer and contingency planning, and deadline management. Running `/capacity-plan` with the relocation as its scope lets Aisha consider spending and schedule in the same plan as headcount.